Operators on a labelling line have grown used to a machine that jams several times a shift. Each jam clears in a few minutes, so nobody raises it. A new continuous improvement lead wants to know whether it is worth anyone's attention, and how it compares with a mixer that fails both often and for long.

The bad actor mode of the breakdown-diagnosis skill in the Claude for Manufacturing plugin ranks assets by downtime minutes and by failure frequency. It describes high frequency with low minutes as chronic small stoppages, usually more fixable than rare catastrophic failures. The fix is often a PM (preventive maintenance) interval, an adjustment, or a design issue everyone has learned to live with. The labeller fits that description. An asset high on both measures, like the mixer, is what the skill calls the genuine bad actor, and the easy decision.